Two colleagues at a logistics firm both run Python 3.9. Lena uses Claude Code with first-party authentication, and her commits still get a security review. Marcus goes through Google Cloud's Agent Platform and gets no model-backed review at all. Each saw a notice about Python once.

The Claude Code security-guidance plugin degrades differently depending on the provider. The trigger is either a failed install of the Claude Agent SDK or a Python older than 3.10. On first-party authentication, the commit review falls back to a single-shot review instead of the agentic one, which is what Lena receives. On a third-party provider such as Amazon Bedrock or Google Cloud's Agent Platform, the model-backed reviews need the SDK themselves, so they skip.

The plugin shows its one-time notice when an older Python is the cause. Both colleagues should move to Python 3.10 or later.